**Q: I always assumed Claude Desktop in third-party mode keeps session credentials purely in memory. So why did I see a credentials file appear in its data folder for a while?**

Some credentials do reach disk briefly. Claude Desktop on third-party (3P) works with processes that cannot receive credentials through an in-memory channel, and for those it writes short-lived credential files that the process reads. Every one of these files is created with owner-only permissions, and the app cleans them up automatically, so you don't need to delete them yourself. They live in two places inside the application-data directory: `ccd-session-secrets/<session-id>/`, which holds AWS credentials files for a running session, and `cli-probe/`, which holds the same kind of files while **Test connection** runs in the in-app configuration window.